**Questions and answers: Braintrust, Claude, bias and deployment**

**Did Braintrust consider other models?**
Yes. Anthropic's case study says that Braintrust, an AI-powered recruiting platform, evaluated several large language models. It picked Claude on the basis of performance, ethical AI capabilities and how well it integrated with the company's tech stack.

**What did the team conclude about bias in Claude's output?**
In the Braintrust team's judgment, Claude excelled at producing ethical, unbiased content. That quality is crucial for professional tasks such as conducting interviews and writing job descriptions. The case study reports the finding about Claude in general, without naming a model version.

**Does Braintrust expect AI to reduce hiring bias?**
The company is excited about Claude's potential to do so. Chief Product Officer Elena Luneva claimed that AI carries no bias from past experiences, and that this yields built-in diversity because previously unseen candidates come into view. This is Luneva's position as stated in the case study.

**How does Luneva see the recruiter's role changing?**
Her argument is that "AI is actually making things more human." Once box-checking and vanilla questions are removed, recruiters can concentrate on finding the right person for the job.

**Where does Braintrust access Claude?**
Emma Teng, Head of AI and Data, explained: "Our overall tech stack is in the AWS environment. So being able to access Claude models in Amazon Bedrock was a great advantage." AWS is Amazon Web Services.

**How was deployment, and how is the system monitored?**
The team found Claude easy to deploy. For monitoring and troubleshooting, it drew on AWS tools like CloudWatch.